An operations lead at an architecture firm wants to train colleagues on AI, but some of them fear that automating admin work will cost them their jobs. She is looking for a company of similar size where things went another way.

Infomedia, a 35-person web firm, is one such case. Carrie Rollwagen, an SVP there, built a two-hour internal Claude training after the Birmingham workshop of the Claude SMB Tour, Anthropic's series of free, hands-on sessions for small businesses. As of September 10, 2026, when Anthropic's Lina Ochman described it, the training had filled four times. Ochman reported that it had moved staff from administrative work into creative roles without shrinking the team. She presented Rollwagen's training as part of a wider lesson from the tour, that small business owners want to learn from their peers.